**I travel abroad for work a few times a year and also plan our family's summer drive. Is the Wyndham plugin for Claude only useful for one kind of trip, or only for hotels in the US?**

It is meant for both kinds of trip, and its reach goes well beyond one country. According to its listing in the Claude marketplace, the Wyndham Hotels and Resorts plugin is intended for planning trips such as family vacations, business stays and road trips. The same listing says the plugin lets you explore thousands of hotels in more than 95 countries. Your work travel falls under business stays, and the summer drive matches the family vacation and road trip cases the listing names.